Changing a tool definition to suit Claude Opus 5.6 alters `tools`, and for a conversation already underway that counts as an edit to earlier content. An edit made before the move, still sitting in the history, poses the same problem. Either one can cause trouble when a thinking block that follows it is sent back, because the Claude API confirms that the system prompt, tools and prior messages are unchanged. Conversations in flight during a migration can therefore fail this test, known as the prefix check.